Imagine an export script that throws an exception whenever a cloud session record carries a state other than `pending`, `active`, `paused`, `archived` or `failed`. It would break on the day a new status ships. The same risk applies to product names and to added fields. For Claude Enterprise integrations with the Compliance API remote session endpoints, the remedy is a forward-compatible handler: unknown `status` and `product_surface` values travel through unchanged, and unexpected fields are skipped without error.